A Go service behind a construction-estimating tool needs to know which contractor accounts Anthropic still approves for an optional safeguards program. The developer is unsure whether to poll for this or wait to be told.

For Enterprise Frontier Safeguards (EFS), polling is the base mechanism. The service runs on a schedule, retrieves the user profile of every contractor, and reads the EFS field on it. In Go that field is `Programs.Efs`, the same spelling that C# uses, and elsewhere it is `programs.efs`.

Status change events, delivered by organization webhook on Claude Platform, are a useful addition, because an event prompts a check ahead of the next scheduled run. They do not report every change, though. A service that relied on events alone could miss a contractor whose status moved, so the scheduled retrieval stays in place after the webhook is added.